**Rebuilding the assistant turn by hand in a tool loop**

*New to tool use. After Claude Opus 5.6 calls my tool, I construct a fresh assistant message with only the parts that look useful, then add the result. Is that fine?*

Don't rebuild it. When you return tool results to Claude Opus 5.6 through the Messages API, echo the assistant message as you received it.

That message can contain `thinking` blocks, since thinking is always on for this model. They're empty by default and easy to mistake for clutter, but empty blocks must go back too. A 400 error results when thinking blocks are:

- edited
- reordered
- partly dropped

Keep the received message intact, and send that copy along with your tool results.